The Open Targets Platform, which Claude accesses with the Open Targets connector, builds and scores target-disease associations by integrating publicly available datasets. Alongside those associations it brings together annotation information on targets, diseases/phenotypes, drugs, variants, genome wide association studies (GWAS), molecular QTL studies and credible sets. The most relevant relationships among these are included as well.